Hold the announcement while any piece is missing. Telling a customer that zero data retention (ZDR) applies to its Claude requests waits on access being on, a record that the customer is eligible, the customer being marked, and its traffic being moved. The offer itself also follows the setup work, unless Anthropic named a later date for a given model. Even then, acceptance of the terms might fall due sooner than that model's deadline for finishing ZDR setup.